After logging a new dispute, a legal operations analyst wants to open the records on disk and check what was saved. He needs to know where they are and what each one holds.

In the litigation-legal plugin from Anthropic's claude-for-legal repository, the `/matter-intake` skill generates a slug from the matter name, using lowercase, hyphens and the year. It writes to these locations:

```
~/.claude/plugins/config/claude-for-legal/litigation-legal/matters/[slug]/matter.md
~/.claude/plugins/config/claude-for-legal/litigation-legal/matters/[slug]/history.md
~/.claude/plugins/config/claude-for-legal/litigation-legal/matters/_log.yaml
```

The file `matter.md` holds the full narrative intake. The file `history.md` is seeded with the intake as its first entry. The log `_log.yaml` gains one appended, structured row for the matter.

The skill also tells Claude to confirm with the user, in these words: "Here's the row I'll write — any edits?" That prompt is where a wrong entry can be corrected.